A founder who needs a market sized, competitors analyzed or finances modeled can use AI for deep research. One who needs a pitch deck, case study, investor memo, PRD or contract can use it for document drafting. For devil's advocate analysis, pre-mortems, scenario planning or roadmap optimization, AI serves as a strategic thinking partner. These are the three uses of AI as an on-call expert that Anthropic sets out in "The founder's playbook: Building an AI-native startup."